**Client ID for the Canvas connector: location**

The Client ID is one of three values, along with Canvas Domain and Deployment ID, that Claude for Education requires to enable its Canvas connector for the Claude LTI integration. It is found in Canvas under **Admin -> Developer Keys**. The administrator enters it in the settings modal that opens after clicking "Enable" on Canvas in Organization settings > Connectors.